**Q: On call, and my unlink call to the Claude API just came back 503. How do I finish the job without wiping anything new?**

Treat a `503` from `POST /v1/user_profiles/{id}/unlink` as a possible partial unlink: only some connections might have ended. Revoke each `connection_id` that you had stored before the failed call. This works at any time, ends what's left, and spares any connection the customer made since. In Python:

```python
import os
from pathlib import Path

import httpx2  # comes with the Anthropic SDK

stored_ids = ["ocon_01HV9Z"]  # stored before the failed unlink
assertion_file = Path(os.environ["CLIENT_ASSERTION_FILE"])

for connection_id in stored_ids:
    response = httpx2.post(
        "https://auth.claude.com/v1/oauth/revoke",
        json={
            "connection_id": connection_id,
            "client_id": "clid_01ABcDeFgHiJkLmNoPqRsTuV",
            "client_assertion_type": "urn:ietf:params:oauth:client-assertion-type:jwt-bearer",
            "client_assertion": assertion_file.read_text().strip(),
        },
        timeout=10,
    )
    if not response.is_success:
        raise RuntimeError(f"Revoke failed: {response.status_code} {response.text}")
```

The file holds your app's client assertion, a JWT. Linked billing belongs to Claude Platform OAuth, a Beta Service that can change and might not suit production use.